**Q: Suppose I put `max_tokens` in a normal call and also inside `extra_body`. Does the Anthropic Python SDK merge them, reject the call, or pick one?**

It picks the `extra_body` value. The Anthropic Python SDK has three request options for sending things that its types don't document: `extra_query` adds a query parameter, `extra_body` adds a field to the request body, and `extra_headers` adds a header. When one of them carries the same name as a documented parameter, the `extra_` version overrides the documented one, so your regular `max_tokens` argument would lose.

That override behavior is why these options come with a security warning: pass them only trusted input data. Untrusted data placed in `extra_body`, `extra_query`, or `extra_headers` could replace documented parameters that your code set deliberately.